# Decision Guide: Which Day Counts as the Cancel-By Date?

Anthropic's renewal-tracker skill, part of the commercial-legal plugin in the claude-for-legal repository, does not accept raw calendar arithmetic as a renewal deadline. Its register must hold the last business day on which cancellation notice is effective. The skill's reasoning is that weekend dates cause more missed renewal deadlines than anything else, and that ingest, when a date enters the register, is the time to catch them. The following questions settle the date.

**Does the date fall on a weekend?** If it is a Saturday or a Sunday, move it back to Friday.

**Is it a holiday where the contract's governing law applies?** If so, move it to the prior business day. The holidays that count depend on the jurisdiction:

| Governing law | Holidays applied |
|---|---|
| US | Federal holidays, plus the state's holidays if a state's law governs |
| England & Wales | Bank holidays |
| Germany | Feiertage, which vary by Bundesland, so Claude is told to ask which one |
| Canada | Federal and provincial holidays |
| Singapore | Public holidays |

**Is the non-US holiday calendar unknown?** The skill has Claude flag that US federal holidays are standing in as a placeholder, and that the effective date needs verifying against the jurisdiction's calendar before anyone relies on it.

**Could the date roll forward instead?** It cannot. A forward roll would put the notice after the close of the window.

**Does the contract set its own rule?** Claude is directed to look for "business day," "received by," "deemed received," "5:00 p.m. [local time]," or a notice-method clause. Where the contract defines a business day or specifies receipt mechanics, such as certified mail or email with read receipt, that definition controls, and any mismatch with the default roll-back gets flagged.